**Stopping traffic to a supplier feed that went bad**

A florist network's supplier feed has started serving garbled prices, and the on-call developer wants Claude to stop calling that host. An existing rule currently permits the calls.

That rule is an allow entry, one kind of domain entry in a Claude Tag Bundle. The Claude Tag API (beta, Claude Enterprise organizations only) can turn it into a block entry for every request to its hosts. With the Python SDK:

```python
client = anthropic.Anthropic()

domain = client.beta.organization.claude_tag.bundles.domains.update(
    "apr_01Tk7mWb4XcQ9dF2yLs8Vn3e",
    bundle_id="capp_011CZkZjLP1cWxj5EtMmdgbq",
    match={"ports": None, "methods": None, "path_patterns": None},
    action={"type": "block"},
)

print(domain.action.type)
```

The first argument is the entry's ID, which starts with `apr_`. A switched `action` must arrive with `ports`, `methods`, and `path_patterns`, and passing `None` for each satisfies that rule. Without them, the request returns `400` with no error code. Domain entries apply only to requests that go through Agent Proxy.